**From a missing tool to a tool call**

A user asks about the weather, and `claude-opus-5-6` has no weather tool in context yet. The model searches the catalog. The Claude API executes the query and answers with `tool_reference` blocks, which point to the matching tools. Without any code from the developer, the API then expands those references into complete definitions. With the definitions loaded, the model chooses `get_weather` and calls it. This sequence of search, references, expansion and call is how the tool search tool works on Claude Platform.